**`advisor_result`**

`advisor_result` is the plaintext content type of the Claude API's beta advisor tool, which lets the request's model consult a second model, the advisor. It appears as the `content` of an `advisor_tool_result` block and has two fields, `text` and `stop_reason`. An advisor that returns plaintext, such as Claude Opus 4.8, produces it. This Python code reads both fields from a Messages `response`:

```python
for block in response.content:
    if block.type == "advisor_tool_result" and block.content.type == "advisor_result":
        print(block.content.text, block.content.stop_reason)
```